**Every time the numbers update, I export a new deck and send it around again. Is that just how it goes, even with Cowork?**

It doesn't have to be. Ask Claude Cowork for a shared artifact, an output that stakeholders reach through one link and that you can refresh from the underlying data. When the data updates, you refresh the artifact, and there's no need to re-send decks. Add wording like this to your ad performance recap prompt:

```
create a shared artifact I can refresh from the underlying data
```

Cowork writes the artifact link back to your working folder, the folder you pointed it at, next to the analysis and the recap deck.